**Q: Writing error handling for a Safety Cases API client. Should 429 and 503 be fatal?**

No, handle both by retrying the request later.

An extra rule applies on Claude Platform on AWS and on Claude Models on Google Cloud (Anthropic managed). There, message reads, meaning requests to read a flagged message, have a rate limit. On those platforms your client should pace its message reads to stay within that limit as well as retrying.

A 503 that keeps coming back on a message read is a separate situation. In that case, check the workspace's customer-managed key if it has one.